# Troubleshooting: Claude Code won't start or resume on a remote host or in VS Code

The Claude Code Desktop app can run a session over SSH, with Claude Code installed on a remote machine. The first three entries below apply to those SSH sessions. The last one concerns the program that the VS Code extension starts.

**`Couldn’t start Claude Code on the remote host` or `Claude Code is missing on the remote host`**
The Desktop app can repair the remote installation. Select **Try again**, or send your message a second time. Either action reinstalls Claude Code on the remote machine.

**`Couldn’t create a worktree on <host>`**
The error card has details that give the cause, so read them first. Then select **Try again** or send a message.

**`Claude no longer has the earlier messages`**
Select **Start fresh** to carry on without the earlier messages. Sending your next message has the same effect, because it also starts fresh.

**`Claude Code could not be started from <command>: it is the <system> build, and this computer needs the <build> build`**
The program at `<command>` was built for a different platform than the one this computer needs. The fix depends on your setup:

- If you set `claudeCode.claudeProcessWrapper`, change it to point at a program built for `<build>`.
- If you didn't set it, install the VS Code extension package for `<build>`.

The message names both builds. `<system>` is the build you have, and `<build>` is the one to get.